Sam adds repositories in two ways: by typing `/add-dir`, and through an internal SDK client that registers them. He wants his setup script to run only for the ones he types, and it needs the folder's path.

Claude Code's DirectoryAdded hook event handles both needs. Its matcher, the value that filters when a hook runs, selects on how the directory arrived: `slash_command` for `/add-dir`, or `register_repo_root` for the SDK control request of that name.

```json
{
  "hooks": {
    "DirectoryAdded": [
      {
        "matcher": "slash_command",
        "hooks": [
          { "type": "command", "command": "/path/to/setup.sh" }
        ]
      }
    ]
  }
}
```

Alongside the common input fields, the hook receives `directory`, the absolute path that was added, and `source`, either `"slash_command"` or `"register_repo_root"`. The script can read the path from stdin with `jq -r .directory`.